**`http_client`, `Timeout`, and transports in Python SDK v1.0**

`http_client`, `Timeout`, and transport objects supplied by an application had to be built from `httpx2` once the Anthropic Python SDK reached v1.0 on August 20, 2026, because the SDK's HTTP layer had moved to that fork of `httpx`. The `DefaultHttpxClient` helpers were unchanged. Applications that relied on tracing or mocking libraries that patch `httpx` needed one more step, a call made at startup:

```python
httpx2.alias_httpx()
```